# Questions and answers: how long a Claude for M365 sign-in lasts

**How long does a claude.ai sign-in to the Claude for M365 add-in last?**
It expires 27 to 30 days after the user signed in, and the user then signs in again.

**Does daily use extend it?**
No. The period counts from the sign-in, however often the add-in is used.

**Is it different for an organization that manages the add-in from the Enterprise Admin Console?**
The same 27 to 30 days apply to a claude.ai sign-in to such an organization.

**Can a sign-in end early?**
Yes. Two examples are revocation of the sign-in and a sign-out in another task pane that shares the same storage.

**A user is prompted every time they open the add-in or the browser. Is that expiry?**
Probably not. A prompt at every launch suggests that the browser or device is failing to keep the storage that holds the Claude account sign-in.

**Which causes should be checked?**
There are five. Blocked third-party storage, Safari, and private browsing apply to Office on the web. Clearing site data on exit is a browser setting or policy. Profile cleanup applies on desktop.

**What setup keeps the sign-in in Office on the web?**
Three conditions go together. The browser is something other than Safari, the window is a normal one and not private, and the browser profile keeps site data and allows it for embedded sites. The last condition matters because browsers treat the add-in's storage in Office on the web as third-party. This setup addresses lost storage only, and the 27 to 30 day expiry still applies.